**Three conditions that fail the Zoom cloud recording check on Windows**

A session may already be recording. The account may not have cloud recording enabled. The user may not be the host, or may lack recording permission. The Zoom plugin's Windows Video SDK cloud recording guide, in anthropics/knowledge-work-plugins, names these three situations as the causes of a failed check before recording, and it advises looking at permissions and account settings to fix the problem. The method that returns the error, as a `ZoomVideoSDKErrors` value, is `canStartRecording()` on `IZoomVideoSDKRecordingHelper`.